**Do the invocation settings on a Claude Code skill change what sits in context before the skill is used?**

One of them does. The difference is whether the skill's description is in context:

| Frontmatter | Description in context? | Full skill content |
| :- | :- | :- |
| (default) | Yes | Loads when invoked |
| `disable-model-invocation: true` | No | Loads when invoked |
| `user-invocable: false` | Yes | Loads when invoked |

`disable-model-invocation: true`, which stops Claude from invoking the skill on its own, also keeps the description out of context. `user-invocable: false`, which lets only Claude invoke the skill, leaves the description in, just like the default. In a regular Claude Code session, the skill's full content waits for invocation under all three settings.